**Restricting a cloud session on your machine**

A Claude Code cloud session connected to your computer can touch files beyond the folder you granted, so you may want to restrict it. The options depend on the platform. macOS and Linux users should turn on the sandbox for shell commands, while on Windows commands run unsandboxed. On any of these platforms, you can add deny rules on the connected computer itself, in the file `~/.claude/settings.json`.